`git.allowed_hostnames` (environment variable `CMA_GIT__ALLOWED_HOSTNAMES`) lists the Git hosts that a session's repositories can be on when running a self-hosted Claude Managed Agents server. It has no default, and the server accepts no repositories until it is set. Hostnames match exactly: wildcards aren't available, and an entry doesn't cover its subdomains. An entry allows port 443, or the single port that it names, as `git.example.com:8443` does.